**Deciding whether a new round's numbers can be trusted**

Three questions apply to every metric and performance column in a freshly scored round: is it there, is its value plausible, and does it fit what this round changed? In the claude-api skill's hill-climbing workflow, `/claude-api hillclimb`, they are asked of the new status table row, and of the Summary tab too if the report comes from the full viewer, `build-report.mjs`. They are the pre-loop spot-checks, re-applied each round before the results are shown to the user.